**Linked billing leaves four customer settings out**

Linked billing, in beta under Claude Platform OAuth, lets your app charge Claude API requests to a customer's Claude organization, but those requests aren't covered by that organization's compliance and security settings. The four that don't apply are its zero data retention (ZDR), its business associate agreement (BAA), its customer-managed encryption keys (CMEK), and its IP allowlist. Your own data retention and encryption keys govern the requests. Any customer that needs HIPAA, FERPA, or customer-managed encryption key coverage for this usage shouldn't be offered Linked billing.